Two complaints reach the developer of a real-estate listing writer. Brokers say the text box stays blank until the whole description lands at once. The backend engineer says his service asks every few seconds whether a job has ended, mostly for nothing.

Claude Managed Agents has a separate mechanism for each. Event deltas answer the brokers: they are live previews of the agent's response text, delivered on the session event stream while the model is still generating, so the interface can show a description as it forms.

Webhooks answer the engineer. They are notifications sent to your HTTPS endpoint when events happen in your Managed Agents resources, a change in a session's status being one example. His service can react to that notification and stop polling.